One choice per request is all that Claude returns to OpenAI SDK code through Anthropic's OpenAI SDK compatibility layer. A script that asks for 3 alternatives in a single Chat Completions call receives a 400 error, and so does a call with any number other than 1. The request field to check in that script is `n`.